Declared boundaries, in preserved thinking on the Claude API, are the points where a harness can re-render `system` and `tools` without a prefix break (a failed check that the conversation before a replayed `thinking` block is unchanged). There are exactly three: a new conversation, a user-invoked reset, and a request after compaction that sends no thinking blocks. A model switch is not one. A re-render that persists into later requests on the model that minted the blocks is a break, and a fixed prompt per model can be one too.